**Downscale at ingestion: first choice for images**

Downscale-at-ingestion ranks first among the ways to manage images in a Claude API conversation under preserved thinking, the check that ties each thinking block to unchanged earlier messages on models such as Claude Fable 5.2 and Claude Haiku 5.5. Each image is reduced once, ahead of the first request that includes it, to a size at which retaining all images in the history is affordable. No image then has to be removed, which makes this the only option that loses nothing.